Amélie works in French with Claude Code on Windows. She wants plain-text replies, but her first PowerShell filter garbled accented characters.

A MessageDisplay hook replaces the reply text that Claude Code shows on screen, and its PowerShell script should set both console encodings to UTF-8 before reading, so non-ASCII text stays intact. She saves this as `.claude/hooks/plain-display.ps1` in her project and registers it as a command hook run through `powershell.exe`:

```powershell
[Console]::InputEncoding = [Console]::OutputEncoding = [Text.UTF8Encoding]::new($false)
$batch = [Console]::In.ReadToEnd() | ConvertFrom-Json
$text = $batch.delta -replace '\*\*', '' -replace '`', ''
@{
  hookSpecificOutput = @{
    hookEventName = "MessageDisplay"
    displayContent = $text
  }
} | ConvertTo-Json
```

The second line parses the batch from stdin. The third strips bold markers and inline code backticks from `delta`, the newly completed text. The last block emits JSON whose `displayContent` Claude Code shows in place of the original.